Will the order-lookup tool simply start working again once the new link is up? The admin at a print-on-demand shop assumes so after a breach, but the entries that staff use in Claude won't follow along.

In Claude Enterprise, those entries are custom connectors, and the breached link is an MCP tunnel. Connectors don't carry over from a compromised tunnel to its replacement. They have to be removed and then added again with new URLs.

An Owner (Owner or Primary Owner) opens **Organization settings > Connectors** (https://claude.ai/admin-settings/connectors) and removes each custom connector that points at the old tunnel domain. If this tunnel's connectors are already removed, the step is skipped. Later, when the new tunnel is set up through the Helm setup or the Docker Compose setup, the connectors are added again as part of that work.